`prompts/initializer_prompt.md` is the first-session prompt of the Autonomous Coding Agent Demo, the `autonomous-coding` quickstart in Anthropic's anthropics/claude-quickstarts repository. The initializer agent, which runs session 1, creates `feature_list.json` with 200 test cases, and the prompt file holds the "200 features" requirement behind that count. Editing the file and changing the requirement to a smaller number adjusts the feature count for faster demos. The demo's README offers 20-50 features as an example of a quicker setting.